A financial agent that needs real-time market data, corporate fundamentals or historical analytics can get them without custom API development when the connections to the data providers are already built. Such direct connections to FactSet, S&P Capital IQ and other data sets make up the market intelligence integrations of the Financial Analysis Solution (FAS), which Anthropic offers financial institutions as a base for building financial services AI agents.